**Getting Claude on Slack and on my phone from Claude Code**

*Is there a quick way from inside a Claude Code session to add Claude to Slack and grab the phone app, or do I need to go hunting for links?*

Both have a command. Run `/install-slack-app` to install the Claude Slack app. It opens a browser, where you complete the OAuth flow that authorizes the app.

For your phone, run `/mobile`. Claude Code shows a QR code for downloading the Claude mobile app. `/ios` and `/android` are aliases of `/mobile`, so any of the three names brings up the code.

```
/install-slack-app
/mobile
```

Send each as its own message, with the command at the start.